A code review bot streams Claude's responses with thinking and raises an error whenever a reasoning fragment arrives as an empty string. Its author assumed that blank fragments mean a damaged response, and the check now fires on ordinary requests.

Empty fragments are normal in the Claude Messages API. The thinking display setting controls the text in `thinking_delta` events. With `"omitted"` (no text, the default on Claude 4.7 and later models and Claude Mythos Preview) or `"updates"` (beta, progress updates only), a thinking block that holds reasoning still streams at least one `thinking_delta` with an empty `thinking` string, then its signature in a `signature_delta`.

A block that has text can also start with empty deltas, so an early blank doesn't prove the block will stay blank. The bot should accept empty strings and keep reading the block through its signature and `content_block_stop`.